`IVirtualBackgroundItem` describes a virtual background in the Zoom Video SDK for Windows. The Zoom plugin's Windows API reference lists four methods on it, which report the image's file path, the image's name, the item's type and whether it is selected:

| Method | Returns |
|---|---|
| `getImageFilePath()` | `const zchar_t*` |
| `getImageName()` | `const zchar_t*` |
| `getType()` | `ZoomVideoSDKVirtualBackgroundDataType` |
| `isSelected()` | `bool` |